**Q: Why does my Rust MCP client identify itself as rmcp instead of by my app's name?**

The likely cause is a missing `ClientConfig`. A client built on `rmcp`, the Rust SDK for the Model Context Protocol (MCP), reports rmcp's own crate name and version unless you give it a config. The Rust client in MCP's client tutorial names itself this way:

```rust
let config = ClientConfig::new(
    ClientCapabilities::default(),
    Implementation::new("mcp-client-rust", "1.0.0"),
);
```

`Implementation::new` takes the name and version to report, so put your own values in place of `mcp-client-rust` and `1.0.0`. The first argument holds the client's capabilities, left at their defaults here. All three types come from `rmcp::model`, and the session is then started from `config` with `serve_with_lifecycle`.